**The context window behind Claude's length limits**

The context window is the amount of information Claude can work with in a single chat, and it is what Claude's length limits relate to. It functions as Claude's working memory: its size determines how much content Claude can process and remember at once. Length limits are distinct from usage limits, which control how much you can interact with Claude over a period of time.